**Is there a way to look for tech jobs on Dice without leaving Claude?**

Yes. Dice has a listing in the Claude Marketplace, at claude.com/marketplace/plugins/dice, whose stated purpose is to "Find active tech jobs on Dice." Once it is added to Claude, it gives you access to Dice's database of active tech jobs through conversational AI search. In practice, that means you run and narrow the job search inside a Claude conversation by describing the roles you want. The listing page carries an "Add to Claude" button, which opens in a new tab.